**Name, description, `input_schema`: one unit of comparison**

The full tool definition is what the prefix check compares in Claude's preserved thinking. That check, run by models such as Claude Fable 5.1 on the Claude API, asks whether the conversation before a replayed `thinking` block is unchanged. For each tool it looks at the name, the description and the `input_schema` together. No part is treated as cosmetic: altering the description of a single tool invalidates every thinking block minted before that alteration, even when all other tools are identical.